**Q: We used to switch off a whole MCP server's tools with `"tool_configuration": {"enabled": false}` in Claude Messages API calls. How is that written now?**

Move the boolean into an MCPToolset, the object of type `mcp_toolset` that sits in the `tools` array. The field `tool_configuration.enabled` is deprecated along with the `mcp-client-2025-04-04` version of the MCP connector, and `default_config.enabled` takes its place. Your off switch becomes:

```json
{
  "tools": [
    {
      "type": "mcp_toolset",
      "mcp_server_name": "example-mcp",
      "default_config": {
        "enabled": false
      }
    }
  ]
}
```

Remove `tool_configuration` from the `mcp_servers` entry, make `mcp_server_name` match that entry's `name`, and change the beta header to `mcp-client-2025-11-20`. The MCP connector, which links Claude to remote Model Context Protocol servers, is in beta.